**Q: I trade a bit on Bitpanda and spotted something with their name in the Claude plugin marketplace. What would it actually let Claude do for me?**

That is the Bitpanda Claude Plugin, which appears in the Claude plugin marketplace under the tagline "Build with Bitpanda". Its listing says the plugin provides skills that give Claude five abilities on Bitpanda: analysing your portfolio, monitoring live crypto markets, querying account data, tracking asset prices and evaluating trading performance. By that description, the plugin covers both your own side of things (portfolio, account data, trading results) and the market side (live crypto markets and asset prices).